**Leaving the room for too long**

Before a long afternoon of meetings, platform engineer Naledi plans to start four cooperating Claude instances on a flaky deployment problem and read the outcome at five o'clock.

She would be using Claude Code's agent teams, an experimental feature that is off until `CLAUDE_CODE_EXPERIMENTAL_AGENT_TEAMS=1` is set in settings.json or the environment. A lead session coordinates teammates that work independently in their own context windows. Letting such a team run unattended for too long increases the risk of wasted effort. Naledi does better to monitor and steer between meetings: check in on teammates' progress, redirect approaches that aren't working, and synthesize findings as they come in. She can talk to any teammate directly without going through the lead, so a teammate chasing a dead end can be given a new direction on the spot.